**Did the scheduled report run, and which folder does it still use?**

Ines, a clinic's office administrator, had Claude schedule a one-time supply-order summary in her Cowork project. The summary hasn't appeared, and she recently removed an old folder from the project.

Her organization deploys Claude Desktop with its own model provider, so the project's list of scheduled tasks says whether a one-time task's run failed, is still running or waits for her. If the organization has turned on the project coordinator, the list also says this about the last run of a repeating task that is on.

The removed folder is worth checking. When a folder is removed from the project, scheduled tasks that Claude has set up in the project stop using it too. The exception is a folder that was the task's first folder, which the scheduled task goes on using.